**Q: I'm curious what actually happens between opening a PR and seeing Claude's comments. Is it one pass over the diff?**

It is a four-stage process. Code Review, Claude's GitHub pull request reviewer for Team and Enterprise plans, runs each review on Anthropic infrastructure in this order:

1. **Find:** several agents examine the diff and the surrounding code in parallel.
2. **Verify:** the candidate findings are checked against the code, and false positives are filtered out.
3. **Rank:** the remaining findings are deduplicated and ranked by severity.
4. **Post:** the results are posted on the pull request.

Even with the Verify stage, Code Review relies on AI and may miss bugs, security vulnerabilities, or other issues.